The Revolut X plugin for Claude lists 15 tools in total. Four of them fall outside its balance, order and market-data tools: `revx_get_transactions`, `revx_get_transaction`, `revx_get_sub_accounts` and `revx_get_trading_volume`. Like the other eleven, these four names begin with `revx_get_`, and the plugin as a whole does not place, replace or cancel orders.